# Decision Guide: Choosing How an Agent Works in Claude Managed Agents

Claude Managed Agents, Anthropic's APIs for cloud-hosted agents, supports more than one working style. These questions point to the relevant features.

**Can you state what success looks like?** If so, consider outcomes. The developer defines outcomes and success criteria, and Claude evaluates its own work and iterates until it gets there. Anthropic's April 8, 2026 announcement listed this feature as a research preview with access by request.

**Do you want tighter control?** Managed Agents, which is purpose-built for Claude, also supports traditional prompt-and-response workflows for that case.

**How hard is the task?** Anthropic reported one measurement in the same announcement. In its internal testing around structured file generation, Managed Agents raised outcome task success by up to 10 points compared with a standard prompting loop, and the largest gains came on the hardest problems. The figure is a maximum, it comes from Anthropic's own tests of one kind of task, and the announcement did not name a model version.

**Can the work be split up?** Multi-agent coordination lets an agent spin up other agents and direct them, so complex work proceeds in parallel. On April 8, 2026 this too was in research preview and required a request for access.

**Does the agent need to reach real systems?** Anthropic's term for the relevant feature is trusted governance. It gives agents access to real systems with three things built in: scoped permissions, identity management and execution tracing.